Agents, sessions and environments in Claude Managed Agents are each managed in their own way. An agent goes through create, update, list-versions and archive. A session has status transitions, semantics for idle and terminated, and rules for resuming. An environment holds cloud and networking config, has management endpoints, and follows a reuse model.